During live charity auctions, bidders type questions about lots to an assistant while the clock runs. The developer wants quicker responses and is willing to pay more for them.

Fast mode is the option to look at in Claude Managed Agents, which is in beta. It takes two steps. First, pick a model that supports fast mode on Claude Managed Agents. Second, write the agent's `model` field as an object and set `speed` to `"fast"` next to the model `id`. An agent is the saved, versioned configuration that sessions run from. With the Python SDK:

```python
agent = client.beta.agents.create(
    name="Auction helper",
    model={"id": "claude-opus-5-5", "speed": "fast"},
    system="You answer bidders' questions about auction lots.",
)
```

Fast mode carries premium pricing, so the developer should account for that cost before switching the auction agent over.